**I called Claude's token counter and got back two numbers. Which one is my actual count?**

Read `input_tokens`. A successful (HTTP 200) call to the Claude API beta endpoint `POST /v1/messages/count_tokens` returns a JSON object like this:

```json
{
  "context_management": {
    "original_input_tokens": 0
  },
  "input_tokens": 2095
}
```

The top-level `input_tokens` field, 2095 here, totals the tokens across the messages, system prompt and tools you sent. The nested value, `context_management.original_input_tokens`, tells you what the count was before context management was applied to the message. Be aware that `context_management` can also come back as null, so check for that before reading the field inside it.